**`results.jsonl` and `trajectory/scores.tsv` in the analyzer's brief**

`results.jsonl` holds every metric's per-case score, and `trajectory/scores.tsv` shows how each case moved across all prior rounds. In eval hill-climbing on a Claude-powered app, the analyzer subagent that proposes changes gets only the train rows of both. It also receives the previous round's train traces, the current version of the artifact being iterated on, the scope and off-limits list, and the metric the round targets. On round 1, that target is the stated goal plus the guardrail metrics that must hold.